**A moderation design for frequently changing policies**

Suppose a team owns its content policy and revises it often, the policy's owners aren't engineers, submitters or auditors need verdicts explained, and identical content is checked again for different placements or policy versions. Those are the situations that the README of Anthropic's "Content policy enforcement with Claude" lists as a fit for its approach. In that cookbook, part of the claude-cookbooks repository, Claude turns policy clauses into rules and reads content into typed fields, while the verdict itself comes from a rule engine written in plain Python.